`client.files.upload()` followed by `client.beta.sessions.create()` is the complete Python sequence for opening a Claude Managed Agents session (beta) with a file already mounted. The upload returns an object whose `id` goes into the `file_id` field of a resource, and the session call also takes the IDs of an existing agent and environment. On Amazon Bedrock, files reach sessions without the Files API.

```python
file = client.files.upload(file=Path("data.csv"))

session = client.beta.sessions.create(
    agent=agent.id,
    environment_id=environment.id,
    resources=[
        {
            "type": "file",
            "file_id": file.id,
            "mount_path": "/data.csv",
        },
    ],
)
```